`env`, `modelOverrides` and `skillOverrides` merge entry by entry when a Claude apps gateway runs with `policy_mode: layered`, the mode that applies every matching policy (Claude Code v2.1.316 or later on every replica). Entries are matched by name, and a name set in several matching policies takes its value from the one listed first. Keys in a policy's `desktop` block are handled separately: all of them except `managedMcpServers` follow the merge rules for the base `desktop` block.